**Someone sent me a Claude chat invite, but clicking it gives me "You need access." What now?**

Check which Claude account you're signed into. An invite link opens only for the email address it was sent to, so you need to click the link in the email and sign in with that same address. Signing in through Google or Apple with a different email produces exactly this message.

The "You need access" page displays the account you're currently using, so you can see whether it matches and switch if it doesn't. If the email was forwarded to you by someone else, switching won't help, and you'll need the person who shared the chat to add your address.